Headlines set in Fraunces, Playfair, or Georgia, individual words picked out in italics, and a terracotta or amber accent against warm off-white add up to a recognizable look. The background color sits around `#F4F1EA`. This combination is the consistent default design style of Claude Opus 4.8, and you can expect to meet it whether you request a slide deck or a web interface.